Halfway through redesigning a coding agent for a point-of-sale system, a developer hits a snag. The tool that launches helper agents, called subagents, now returns immediately, and the lead agent, Claude Fable 5.1, can move on. Sometimes, though, its next step is wiring up a receipt module that a helper has not finished writing, and the lead has no way to say it needs that output first.

The missing piece is a separate tool that the lead can call to wait for a subagent's result. Waiting then becomes the model's choice instead of something the harness forces on every delegation. The launch tool stays as it is, and results still come back in a later `user` message when ready. Claude Fable 5.1 often waits even in this setup; the time savings come from runs where it continues with other work.